**Q: What does `isError` mean in the `app.downloadFile` result, and is checking it enough?**

For an MCP App running in Claude, `isError: false` means that Claude started the download. With `isError: true`, tell the user that the download didn't finish. Checking the flag isn't enough, because the promise can also reject, and then there is no result to read. Catch the error and look at its message and `code` to find the cause, such as `Invalid params for ui/download-file`, `Request timed out`, or code `-32601`. After a timeout, the **Download file** dialog can stay open with a working **Download** button, so don't tell the user that nothing was saved.